A developer at a freight company, Aiko, has added a step where her remote Model Context Protocol (MCP) server asks the dispatcher to confirm a delivery window. Her logs show Claude using the older `initialize` handshake, and her server is slow to respond after sitting idle.

The confirmation step is MCP elicitation, a form or link request made during a tool call, and in Claude it depends on specification version 2026-07-28. Claude picks the version by calling `server/discover` to ask which versions the server supports. Aiko's server has to answer within a second or two and list `2026-07-28` in `supportedVersions`. Otherwise, Claude uses `initialize`. She should check both the response time and the list. Some Claude connections use `initialize` without asking first, so her endpoint should keep serving older versions too.